Reliable triggering shows that an agent loads an Agent Skill at the right moments, but trigger tests record only whether the skill was invoked. Whether the resulting work is any good is a separate question. To answer it, the author sets up test cases, grades the results they produce and iterates on the skill. This step, evaluating skill output quality, comes next after the skill's `description` has been tuned to trigger dependably.